Zoom Rooms Account is a tag, or group of endpoints, in the Zoom Rooms API that covers account-level configuration. The Rooms reference in the Zoom plugin for Claude (anthropics/knowledge-work-plugins) lists four operations under it, spread over two paths. `/rooms/account_profile` holds the Zoom Room account profile and `/rooms/account_settings` holds the account settings. Each path is read with `GET` and updated with `PATCH`.

```
GET   /rooms/account_profile    getZRAccountProfile
PATCH /rooms/account_profile    updateZRAccProfile
GET   /rooms/account_settings   getZRAccountSettings
PATCH /rooms/account_settings   updateZoomRoomAccSettings
```